**Q: How fast is the real-time fraud monitoring in Anthropic's financial services agent guide supposed to be, and what feeds it?**

According to Anthropic's financial services guide to building autonomous AI agents, real-time transaction monitoring uses Claude in Bedrock to process millions of transactions per second, with response times under 100 milliseconds. Those figures are the guide's own description of the design.

Two components work together in that architecture. Bedrock supplies streaming inference, and it is combined with Amazon Kinesis Data Streams. The pairing analyzes three things instantly: transaction patterns, merchant profiles and customer behavior. The guide frames this as an answer to a problem fraud teams face, which is analyzing millions of transactions in real time while fraudsters keep changing their tactics.